To see which contractors still owe a W-9 form before filing, an owner reads a numbered list that gives each amount paid and a reminder to ask for the form. W-9 status is also tracked in a table as on file, missing, or unknown, beside columns for payee name, total paid, data sources, and notes. These are the missing W-9 action list and the 1099-NEC candidates table in the 1099 prep package of tax-season-organizer, a skill in Anthropic's Small Business plugin.